**Cluster A already runs our MCP tunnel stack and cluster B is next. What changes in the Owner's steps?**

The first step drops out. For another install of an existing Claude Enterprise MCP tunnel, the Owner doesn't click **Create tunnel**. They open the page of the tunnel that cluster A already uses in claude.ai and create a new connect token there, naming it for the cluster B install. A connect token is the credential a tunnel client connects with, and any client that holds it can receive any request for the tunnel. The new token is shown once, so the Owner copies it, records its expiry date, and sends it through the organization's secrets manager. If both clusters share one certificate authority, use your own server certificate or your own CA.